While an apartment-hunting agent is working, Claude's response comes back with `stop_reason: "pause_turn"`, and the user has already typed another message. The agent runs on a message thread, the beta Messages API feature that keeps the conversation on the server (header `message-threads-2026-08-12` on every request).

Hold the user's message, because no new `user` message should be sent while the turn is paused. Resume with a continue request that points at the paused response and has an empty `messages` array:

```json
{
  "thread": {"type": "continue", "previous_message_id": "<paused response id>"},
  "messages": []
}
```

As with any continue request, leave out `system` and `tools`; sending either is a 400. Threads are best-effort, so this request can return a 404 `thread_not_found`. In that case replay, sending the full conversation from your own copy in a new create request, and include the paused response in it.